"Midputs" is the name that the user research (UXR) team gives to the half-finished work Claude makes between inputs and outputs, according to Kevin Martin's article "How the Claude Code team uses Artifacts." In software development, the input is often an idea or hypothesis, the midput is a prototype artifact, and the output is a formal CR, assuming the prototype holds up. The article treats midputs as a kind of ephemeral, short-lived artifact.